**What are the page sizes and a polite polling rate for Anthropic's legacy usage and cost reports?**

On the legacy Admin API reports, `GET /v1/organizations/usage_report/messages` and `GET /v1/organizations/cost_report`, `limit` counts time buckets rather than rows. The values depend on the bucket width:

| Width | Default | Maximum |
| --- | --- | --- |
| `1d` | 7 | 31 |
| `1h` | 24 | 168 |
| `1m` | 60 | 1,440 |

The cost report is daily only. When your range holds more buckets than one page, follow `next_page` for as long as `has_more` is true. You can fetch consecutive pages quickly, but a job that polls repeatedly should stay at roughly one call a minute.